**Q: I copied `RecordingManager` from the Zoom plugin's Windows cloud recording example. It looks like `StartRecording()` already checks whether recording is allowed before it tries. Am I reading that right?**

You are. In this Zoom Video SDK example from Anthropic's knowledge-work-plugins repository, `StartRecording()` begins by calling `CanStartRecording()`. That method fetches the recording helper with `getRecordingHelper()` and then checks the helper's `canStartRecording()`. Only if the check succeeds does `StartRecording()` go on to call `startCloudRecording()`, and otherwise it returns false straight away:

```cpp
bool RecordingManager::StartRecording() {
    if (!CanStartRecording()) {
        return false;
    }
    
    ZoomVideoSDKErrors err = m_recordingHelper->startCloudRecording();
    if (err == ZoomVideoSDKErrors_Success) {
        std::cout << "Cloud recording started" << std::endl;
        return true;
    }
    
    std::cout << "Start recording failed: " << err << std::endl;
    return false;
}
```